Ahmed maintains an internal collaboration tool that his company ships as a desktop app built with Electron. A colleague is working on a React Native version for phones. Both are adding Zoom meetings, and Ahmed asks whether the usual checklist of credentials and call order covers their case.

It covers only part of it. The Zoom plugin in Anthropic's knowledge-work-plugins repository includes a 5-minute preflight runbook for the Meeting SDK Web Client View, and its first step states: "Wrapper platforms (Web/React Native/Electron) require extra runtime and bridge checks."

Ahmed's Electron app and the React Native app both appear in that list, as does Web. So besides confirming that the project is a Meeting SDK embed path, each developer should also check the runtime and the bridge on the wrapper platform before moving on to deep debugging.